**Showing actions to users and recording them**

Logging, tracing and replaying an agent's actions depends on structured arguments, which a harness receives when the action is typed. Putting an action in front of a person raises a different need: a clear question in a modal, several options to choose from, or a pause in the agent loop until feedback arrives. Anthropic's April 2, 2026 article on agent harness design for Claude covers both the observability need and the UX need, and it answers them with dedicated tools.